**Exercise: expose a warehouse stock check to an agent**

*Problem.* An internal inventory service is reachable from your Claude Managed Agents self-hosted sandbox (beta). Using the Python SDK, let the agent check stock by SKU.

*Solution, part 1: declare.* Add an entry of type `custom` to the agent's `tools`, with a name, a description and a schema for the input:

```json
{
  "type": "custom",
  "name": "get_stock_level",
  "description": "Look up the stock level of an item by SKU.",
  "input_schema": {
    "type": "object",
    "properties": {
      "sku": { "type": "string", "description": "The item SKU" }
    },
    "required": ["sku"]
  }
}
```

*Solution, part 2: register.* Implement the tool under the identical name and hand it to the worker:

```python
import asyncio
import os
from anthropic import AsyncAnthropic, beta_async_tool
from anthropic.lib.environments import EnvironmentWorker
from anthropic.lib.tools.agent_toolset import beta_agent_toolset_20260401


@beta_async_tool
async def get_stock_level(sku: str) -> str:
    """Look up the stock level of an item by SKU."""
    return f"{sku}: in stock"


async def main() -> None:
    environment_key = os.environ["ANTHROPIC_ENVIRONMENT_KEY"]
    environment_id = os.environ["ANTHROPIC_ENVIRONMENT_ID"]
    async with AsyncAnthropic(auth_token=environment_key) as client:
        await EnvironmentWorker(
            client,
            environment_id=environment_id,
            environment_key=environment_key,
            workdir="/workspace",
            tools=lambda env: [*beta_agent_toolset_20260401(env), get_stock_level],
        ).run()


asyncio.run(main())
```

*Discussion.* The `tools` factory returns one list: the built-in tools, unpacked from `beta_agent_toolset_20260401(env)`, followed by the function decorated with `@beta_async_tool`. The name `get_stock_level` must be the same in both parts, and `/workspace` must already exist at startup.

The function body here is a placeholder for the real call. That call can succeed because the tool executes inside your sandbox and can use whatever internal services, credentials and network egress the sandbox was given. Anything outside that configuration is out of the tool's reach.